A bucket that fills with new objects can look like proof that every kind of Enterprise Frontier Safeguards (EFS) data is flowing, but it isn't evidence about Transcripts or Safety Cases. When you check a setup of this beta feature on Claude Models on Google Cloud (Anthropic managed), you first send the new workspace test requests free of sensitive data, and afterward you look in your bucket for arrivals. Finding them is still a required part of the check. They belong to one category only, and that category is Sealed Safety Data.